# Questions and answers about the `diagnostics` response field

Cache diagnostics on the Claude API compares a request with an earlier one, named in `diagnostics.previous_message_id`, to explain misses in prompt caching. It is stable on the Claude API and on Claude Models on Google Cloud (Anthropic managed).

**What can the field contain?**
The `diagnostics` field on the response `Message` takes one of three values: `null`, `{"cache_miss_reason": null}`, or `{"cache_miss_reason": {...}}` with a reason inside.

**Does `null` prove that my prompt was unchanged?**
Not by itself. You also get `null` when the request left out the `diagnostics` object, and when `previous_message_id` was `null`, as on a first turn with nothing to compare. Once those two cases are ruled out, `null` says that nothing diverged before the last cache breakpoint.

**Why is the object present while the reason inside it is `null`?**
The API had not finished comparing when it serialized the response. A response that starts very quickly can cause this. The result is inconclusive, so look at the next turn.

**What does the number beside the type measure?**

```json
"diagnostics": {
  "cache_miss_reason": {
    "type": "system_changed",
    "cache_missed_input_tokens": 41850
  }
}
```

`cache_missed_input_tokens` is an integer estimate of the input tokens that came after the point of divergence, which indicates how much cacheable prefix was lost. The four `*_changed` types carry it: `model_changed`, `system_changed`, `tools_changed` and `messages_changed`.

**Can I reconcile that number with my bill?**
No. The estimate comes from byte lengths before tokenization, so it shows magnitude only. It may not match `usage.input_tokens`, and it is occasionally larger.